A newly hired in-house counsel finishes logging her first regulator inquiry with Claude and asks herself what comes next. She does not want the tool to choose a course of action for her.

The `/matter-intake` skill in the litigation-legal plugin of Anthropic's claude-for-legal repository tells Claude to end with a next-steps decision tree, a set of options defined in the `## Outputs` section of the plugin's CLAUDE.md file. The tree has five default branches: draft the X, escalate, get more facts, watch and wait, and something else.

Those five are a starting point rather than a lock-in. The skill instructs Claude to customize the options to what the intake just produced, so her tree should reflect the inquiry she logged. The choice remains hers, as the skill puts it: "The tree is the output; the lawyer picks."